**Q: I'm pretty new to using Remote Control with Claude Code. A slash command wouldn't launch, and the reply said it "didn't start" and that I should type it myself. Type it where, exactly?**

Type it in the terminal or in the Claude mobile app. What you ran into is a limitation of Remote Control in Claude Code, and it shows up in one of two wordings: a message containing `didn’t start. To run it, type it yourself`, or the more specific `/subtask only runs when you type it yourself in this session`.

Both have the same remedy. If `/subtask` was the command that got refused, for example, enter `/subtask` yourself at the terminal or from the Claude mobile app.